A cycling-route app's agent looks up trail conditions on the web and opens a dozen pages along the way. The usage report that the developer built shows several searches but zero page fetches, which looks like a broken counter.

The report draws on the `session.usage` event from Claude Managed Agents (beta), a snapshot of the session's cumulative usage. It contains token totals, `list_cost` (spend at public list rates), `active_seconds`, request counts under `server_tool_use`, and the session's `budget` when there is one.

The two counts under `server_tool_use` behave differently. `web_search_requests` is priced into list cost per request, at $10 per 1,000 searches. `web_fetch_requests` reads `0` because web fetch requests have no per-request charge and aren't metered. The zero doesn't mean that the agent opened no pages, so the report shouldn't present it as a fetch count.